**My new classification prompt for Claude just reads better than the old one. Is that enough reason to ship it, or do I need numbers?**

Get numbers. The Claude Cookbook guide "Classification with Claude" (May 19, 2024) argues for empirical evaluation over intuition when engineering prompts, and it measures accuracy after every change to its insurance ticket classifier.

That habit showed which techniques added value and by how much. On 68 test tickets, a simple prompt scored about 70%, adding RAG (retrieved labeled examples in the prompt) reached 94%, and adding chain-of-thought (step-by-step reasoning before the label) reached 97%, against a random baseline near 10%. To do the same, run your old and new prompts on one labeled test set and compare their accuracy.